**The `write:claude_tag` scope and Bundle plugins**

`write:claude_tag` is the scope that lets an Enterprise Admin API key change the plugins of a Claude Tag Bundle, the object that gives Claude tools in the Slack channels and workspaces it's attached to. For adding a plugin, this scope is sufficient by itself. Reading a Bundle's list uses `read:claude_tag`, and looking up your organization's plugin IDs uses `read:plugins`, but the add requires neither of those. The Claude Tag API is in beta (header `experimental-claude-tag-2026-10-21`) and is open only to Claude Enterprise organizations.